The capture checklist of the `build-agent` skill in Anthropic's Small Business plugin has ten fields for recording an owner's task:

```
Task:        <what the owner calls it>
Trigger:     <what makes them do it — a date, an email, a request>
Frequency:   <weekly, monthly, ad hoc>
Sources:     <every system, file, or inbox involved>
Sequence:    <steps, in order>
Rules:       <thresholds, exclusions, exceptions>
Judgment:    <where they decide, not the process>
Output:      <what exists at the end, and who sees it>
Never:       <what it must not do on its own>
Time:        <how long it takes by hand — this is the ROI number>
```